For her book club, Anneke stores reading schedules in her own Microsoft cloud folder, and a friend has shared a spreadsheet of meeting hosts with her. She wants Claude, on her Max plan, to find both files, but the file tools she sees all have names that suggest a company intranet she doesn't have.

Those are the `sharepoint_*` tools of Claude's Microsoft 365 connector, and they do fit. When the connector is linked to a personal Microsoft account (available on Free, Pro, Max, and Ultra plans), the `sharepoint_*` tools operate on the person's own OneDrive. Their reach includes shared items the person has added to that OneDrive, so Anneke should add her friend's spreadsheet to hers first.

With a personal account these tools don't use `Sites.Read.All`, a Microsoft Graph permission.